**`onShareSettingChanged`, `onSharingActiveMonitorChanged`, `onUnsharingWindowsChanged`**

`onShareSettingChanged` is a share callback of the Zoom Video SDK's `IZoomVideoSDKDelegate` that fires when share settings change. `onSharingActiveMonitorChanged` fires when the active monitors displaying the share change. `onUnsharingWindowsChanged` is listed in the Zoom plugin's Windows delegate template too, but it is marked macOS only.

```cpp
void onShareSettingChanged(ZoomVideoSDKShareSetting setting) override {}
void onSharingActiveMonitorChanged(IVideoSDKVector<void*>* monitorIDs,
                                   IZoomVideoSDKShareHelper* pShareHelper,
                                   IZoomVideoSDKUser* pUser,
                                   IZoomVideoSDKShareAction* pShareAction) override {}
void onUnsharingWindowsChanged(IVideoSDKVector<void*>* windowsList,
                               IZoomVideoSDKShareHelper* pShareHelper,
                               IZoomVideoSDKUser* pUser,
                               IZoomVideoSDKShareAction* pShareAction) override {}
```